**`inferenceCredentialKind: "interactive"` for Vertex AI Google sign-in**

`inferenceCredentialKind: "interactive"` became the Vertex AI credential kind for Google sign-in on third-party (3P) deployments in Claude Desktop v1.40609.0 (2026-08-27), matching other providers. The earlier value `oauth` kept working until October 7, 2026 (12:00 PM Pacific Time). Configuration delivered as nested JSON, from a self-hosted bootstrap server or a Setup JSON export, was to keep `oauth` until the whole fleet ran this release or later: an older desktop dropped the Google client ID from a nested `interactive` credential, and Vertex sign-in stopped working. Flat MDM keys, .mobileconfig files and .reg files were unaffected.